A run of the Compliance API's daily Security posture check that never read the organization, or that reports `not_evaluated` for a control, neither advances nor resets the count of runs without an attestation. Once two consecutive counted runs lack the attestation, you resolve the stand-in you kept for its missing activity and send that to review. Review is skipped if both runs show `descriptive`, or if a newer stored activity or an unresolved row 10 mismatch for the control accounts for it. The stand-in in question is the row 10 placeholder.